Worried that helpers vanish once a job finishes, the developer of a tide-and-surf forecast site copies each helper's token numbers every minute while the job is alive. The copying is unnecessary.

These helpers are the threads of a workflow run, an execution of an agent-written program in Claude Managed Agents (dynamic workflows, beta, header `managed-agents-2026-04-01`). The server archives a run's threads, but the session's thread list still includes archived ones, with status `terminated`. After the run ends, the developer can list the threads, pick those carrying the run's `workflow_run_id`, and total the token counts in `usage`.

Adding up each thread's `list_cost` is also possible, with two caveats: that sum leaves out session runtime, and every figure in it was rounded separately before being added.